Productive's connector for Claude handles time tracking in three ways. Time entries can be logged, updated and deleted. Timers can be started and stopped. Timesheet submissions can be managed. These actions take place in the user's workspace in Productive, the agency management platform whose connector is listed on the Claude marketplace.